Upgrades at a harbor-berth scheduling startup follow a simple routine: install the new server version, then watch for complaints. Its agents, however, depend on tokens from two authorization servers run by other people, who hear nothing about the upgrade.

The routine needs two additions, both ahead of the upgrade. The agents use workload authorization grants, a beta feature of self-hosted Claude Managed Agents in which the server signs a short-lived JWT for an agent and trades it at an authorization server for an OAuth access token.

1. Read the `CHANGELOG.md` of the new release and look for changes to grants.
2. Tell the administrator of each authorization server about those changes. With two authorization servers, the administrators of both get the message.

The authorization server sets the limits on an agent's access, so its administrator is a party to how grants work in the deployment.